While auditing old configuration files at a newsletter company, an engineer finds four scheduled jobs pointing at four early models: Claude Instant for subject lines, a Claude 1 model for tagging, Claude 2.1 for summaries, and Claude Sonnet 3 for translations. She wants to know the history of each before planning replacements.

Anthropic retired the Claude 1 and Claude Instant models on November 6, 2024, after announcing the deprecation of the Claude 1 models on September 4, 2024. Separately, on January 21, 2025, Anthropic announced the deprecation of Claude 2, Claude 2.1, and Claude Sonnet 3. All four jobs therefore name a model that was retired or deprecated and need a different one. She can use the Models API, which queries available models and validates model IDs, to pick replacements and check them.